When Anthropic writes to an organization about one Safety Case, several of them, or the organization overall, the message arrives as a Safety Notice in the beta Safety Cases API of the Compliance API. It may ask for an answer by the time in `respond_by`, where `null` means no deadline. A quiet notice feed doesn't mean that nothing is open: a Safety Case without a file in the Case bucket (your cloud bucket for Safety Case files) receives no automatic reminder, so poll for the cases themselves.